Requests such as "Give me a deal flow digest for this week", "Weekly funding recap for [sector]", "deal roundup", "what happened in [sector] this week" or "Capital markets update for my coverage universe" all ask for recent funding activity to be compiled into a briefing. These requests, and periodic briefing requests about deals, raises or rounds in general, are the triggers for funding-digest, the skill in the partner-built S&P Global plugin (anthropics/financial-services) that produces a single-slide PowerPoint summary.